# Exercise with Solution: Write an Output Collector for Managed Agents

**Task.** A Claude Managed Agents session has just emitted `session.status_idle`, and its agent wrote charts to `/mnt/session/outputs/`. One input file was mounted when the session began. Using the Python SDK, save only the agent's outputs under `session_files/<session id>/`.

**Solution.**

```python
import os
import time

out_dir = os.path.join("session_files", session.id)
os.makedirs(out_dir, exist_ok=True)

for attempt in range(3):
    files = client.beta.files.list(
        scope_id=session.id,
        betas=["managed-agents-2026-04-01"],
    )
    outputs = [f for f in files.data if f.downloadable]
    if outputs:
        break
    time.sleep(2)

for f in outputs:
    file_content = client.beta.files.download(f.id)
    out_path = os.path.join(out_dir, f.id)
    file_content.write_to_file(out_path)
    print(f"Saved {f.filename} to {out_path}")
```

**Marking guide.** A correct answer gets four points right.

1. *Scope.* The beta call `client.beta.files.list` receives the session ID as `scope_id` along with `betas=["managed-agents-2026-04-01"]`, and the code reads entries from `files.data`.
2. *Timing.* Output files take about 1 to 3 seconds after `session.status_idle` to appear in the list. The loop makes one attempt plus two retries, which matches the advice to retry once or twice on an empty result.
3. *Filtering.* Mounted files are part of the same list. Anything whose `downloadable` field is false is left alone, and the emptiness check runs on the filtered entries so that the mounted input cannot end the retries early.
4. *Paths.* The destination is built from `f.id`. An answer that joins `out_dir` with `f.filename` loses this point, because the filename is untrusted and must not serve as a path.